Subscribers sometimes ask whether looking up nonprofits in Claude adds to their bill or means registering with another service. For anyone on a paid Claude plan (Pro, Max, Ultra, Team, or Enterprise), the answer to both questions is no. Access to Benevity's nonprofit database costs nothing extra and calls for no separate account when it comes through the Benevity connector.